`setRawDataResolution` sets the resolution of a raw video renderer in the Zoom Meeting SDK for Linux and returns an `SDKError`. The Zoom plugin's Meeting SDK Linux guide uses that return value for flexible resolution selection that adapts to the SDK version: it tries 1080p, then 720p, then 360p, and keeps the first one that returns `SDKERR_SUCCESS`.

```cpp
ZoomSDKResolution resolutions[] = {
    ZoomSDKResolution_1080P,
    ZoomSDKResolution_720P,
    ZoomSDKResolution_360P
};

for (auto res : resolutions) {
    SDKError err = video_renderer->setRawDataResolution(res);
    if (err == SDKERR_SUCCESS) {
        std::cout << "Using resolution: " << res << std::endl;
        break;
    }
}
```